`wrkspc_01AbCdEf23GhIj` is an example of a workspace ID in Claude Models on Google Cloud (Anthropic managed). Each workspace has its own ID, and the ID begins with `wrkspc_`. The ID you set for a request decides ownership: files, skills, batches, Claude Managed Agents sessions and other workspace resources belong to the workspace with that ID. Setting a different ID for a request ties its resources to a different workspace.